Desk nameplates at an architecture studio get printed from a small Go program, and the office manager wants one for each person in the studio's Anthropic organization. The developer has sketched a recursive function that calls an HTTP endpoint until the response looks empty.

The Go SDK makes that function unnecessary. Member lists come from the Admin API, which manages an organization on Claude Platform and is in SDK releases from August 26, 2026 on. Reading everyone takes three steps: create the auto-paging iterator, loop over it, and check for an error afterwards.

```go
users := client.Beta.Organization.Users.ListAutoPaging(ctx, anthropic.BetaOrganizationUserListParams{Limit: anthropic.Int(10)})
for users.Next() {
	user := users.Current() // ...
}
if err := users.Err(); err != nil { /* handle */ }
```

`Next()` moves forward and pulls in further pages, `Current()` hands over the member at that position, and `Err()` is checked after the loop, before any nameplates go to the printer.